`toolrunner.NewBetaToolFromBytes` creates a tool for Claude in the Anthropic Go SDK from a JSON schema supplied as bytes. Its four arguments are the tool's name, its description, the schema bytes and the handler function that executes the tool. The call returns the tool and an error. In this example, `handler` is a function that takes a `context.Context` and the tool's input struct.

```go
weatherTool, err := toolrunner.NewBetaToolFromBytes(
	"get_weather",
	"Get current weather for a city",
	[]byte(`{
		"type": "object",
		"properties": {
			"city": {"type": "string", "description": "The city name"}
		},
		"required": ["city"]
	}`),
	handler,
)
```